A developer on a payroll product edits a few lines in the packaged procedure that Claude follows to validate timesheets. The procedure passed review months ago, so he wants to ship the small change today after one quick manual try.

That procedure is an Agent Skill, and enterprise practice on Claude Platform sets two gates before a new version reaches production. First, the full evaluation suite must run. An evaluation suite is a set of 3–5 representative queries for the Skill, covering cases where it should trigger, cases where it should not, and ambiguous edge cases.

Second, every update counts as a new deployment and requires a full security review. The reviewer reads all content in the Skill directory and checks scripts, network calls, adversarial instructions and hardcoded credentials. The author should not be his own reviewer, so a colleague handles that step before promotion.